"Video SDK Triage Intake (What to Ask First)" is a reference document in the video-sdk skill of the Zoom plugin, a partner-built Claude plugin kept in the anthropics/knowledge-work-plugins GitHub repository. Its file path is `partner-built/zoom-plugin/skills/video-sdk/references/triage-intake.md`. The document is meant for the moment when someone says "Video SDK isn't working" and has not given enough context, and it lists the information to ask for first.